After a shopper signs in, a furniture store's chat assistant on Claude Sonnet 5.6 inserts an order-tracking tool into its request. The developer sees that the turn right after sign-in never hits the prompt cache, however long the chat already was.

In the Claude API, the `tools` array is normally fixed for a conversation's lifetime. It sits at the very front of the prompt prefix, so editing it invalidates the entire cache, not just a piece of it.

Mid-conversation tool changes, a beta feature that Claude Sonnet 5.6 supports, lets the app add and remove tools between turns while the cached prefix survives. The app leaves `tools` as first sent and appends a `{"role": "system", ...}` message to `messages[]` holding a `tool_addition` or `tool_removal` block. The request needs the beta header `inline-tools-2026-09-15` or `mid-conversation-tool-changes-2026-07-01`; on Bedrock Mantle and Vertex only the latter is available.